**`source` versus `name` for MCP trust (TypeScript Agent SDK)**

`source` on `McpServerProvenance` (Agent SDK v0.3.274 or later) is the field to use when deciding how much to trust an MCP server in the TypeScript Agent SDK. It reports where the server's definition came from. The server's `name` and the `mcp__<server>__` prefix on its tool names are not a basis for trust. Whenever `source` is anything other than `sdk`, `name` is untrusted text and must be escaped before it is displayed.

```typescript
function nameNeedsEscaping(server: McpServerProvenance): boolean {
  return server.source !== "sdk";
}
```